`/math-proof:siege` is the multi-agent skill in Anthropic's math-proof plugin for Claude Code. The user's session does no mathematics itself. Instead it spends hours running rounds of sub-agents, each of which starts fresh. In every round a sub-agent called the judge writes a few self-contained questions, and independent worker sub-agents answer them in parallel. The judge also keeps a ledger recording what has been proved, what has been refuted and what remains open.